# Troubleshooting: long Claude responses fail in the Anthropic Java SDK

Three different limits can interrupt a long-running Claude API call made with the Anthropic Java SDK. The symptom shows which one to inspect.

**A non-streaming request with a large `maxTokens` fails or times out with no response.**
Some networks drop a connection after it has been idle for a while, and the request then ends before anything arrives from Anthropic. The SDK pings the API periodically to keep the connection alive, which reduces the impact of such networks. The recommended approach is still to stream longer-running requests and to avoid a large `maxTokens` value on a non-streaming call. Separately, a non-streaming request hits the default timeout at 10 minutes.

**A stream starts, goes quiet, and then fails.**
After a stream has begun, 5 minutes without data makes it fail. A different limit is built with `Timeout` and passed as the `timeout` of the streaming request:

```java
Timeout.builder().read(Duration.ofMinutes(15)).build()
```

That value allows 15 minutes with no data. Using `Duration.ZERO` for `read` removes the limit.

**A stream stops at the same elapsed time on every run, even while data is arriving.**
Look for a whole-request `timeout`, for example `.timeout(Duration.ofSeconds(30))`. Such a setting is not restricted to non-streaming calls. It terminates any stream that lasts longer than the given duration, so the value has to be long enough for the full streamed response.